# Questions and answers: MCP events and the group behind them

**Which group defines how Model Context Protocol (MCP) servers push notifications to clients?**
The Tasks and Events Working Group (WG) does. Its aim is a standardized callback mechanism, webhooks or similar, with ordering guarantees that hold across all transports.

**Has the group always had that name?**
No. It was first chartered on 2026-03-24 as the Triggers and Events WG. The present name dates from 2026-10-16, when the scope for Tasks, MCP's foundation for durable asynchronous execution, came over from the Agents WG along with the Tasks leads.

**Where does the Events specification stand?**
The Events specification is SEP-3415: Events Extension, a SEP being a numbered proposal for the MCP specification. Among the group's work items its status is Final. Peter Alexander, whose GitHub handle is @poita, is the champion, and the extension's repository is `modelcontextprotocol/ext-events`.

**Is SEP-3415 the group's only active item?**
It is one of three. Alongside it are Tasks stabilization and core protocol promotion, and a reference implementation in Tier-1 SDKs.

**What has to be specified for the callback work to count as a success?**
One of the group's success criteria is an accepted SEP that defines two things, the trigger/callback mechanism and its subscription lifecycle. A proposal that covered only the mechanism, or one that was never accepted, would not match that description.

**Can the group change the transport to deliver events?**
Changes to the transport wire format or session model are out of its scope, because the Transports WG owns them. The two groups coordinate on transport-specific delivery behavior.